The **Workspace** filter on the Claude Console's OpenTelemetry settings page should show **All** when you change which workspaces a destination covers. A destination is the OTLP endpoint that receives Claude API spans from its covered workspaces. With the filter on **All**, click the destination, edit its **Workspaces** section, and click **Save**. Changing destinations takes the admin role in the Console organization.